**Q: What is T. Rowe Price ultimately aiming for with AI? Just better investing?**

Investing is one of three targets. T. Rowe Price's stated ambition is to lead the investment management industry in how AI is applied to investing, to running the firm, and to serving clients. This is the firm's own statement of what it wants to achieve. It accompanied the September 10, 2026 announcement by T. Rowe Price and Anthropic on expanding Claude across the firm's investment organization, work that fits into broader AI efforts including training, talent development, and responsible-use guidance.